**What exactly does Claude produce after reading through the deck in deck-refresh Phase 2?**

It produces a list that serves as the plan. In Phase 2 of the deck-refresh skill, part of the pitch-agent plugin in Anthropic's financial-services repository, Claude is told to read every slide and find every instance of each old value. For each old value, the list records three things: every location where it appears, the exact text it appears as, and what it will become. That list is what the user then sees for approval. One group in the skill's illustrative plan looks like this:

```
$485M → $512M (Revenue)
  Slide 3  — Title box: "Revenue grew to $485M"
  Slide 8  — Chart axis label: "485"
  Slide 15 — Footnote: "$485.0 million in FY24 revenue"
```